# Code review: summarizing Claude Code team memory activities in Python

A Python function turns records from the Claude Compliance API (`GET /v1/compliance/activities`) into one-line summaries. This version was submitted:

```python
def summarize(activity):
    if activity.get("deleted_all"):
        return "team memory wiped"
    written = len(activity.get("keys_written") or [])
    removed = len(activity.get("keys_deleted") or [])
    return f"{activity.get('repo')}: +{written} -{removed}"
```

**Comment 1: check the type first.** `deleted_all` is a required boolean on more than one activity. On `claude_code_team_memory_updated`, which records an update to Claude Code team memory shared with the organization, true means the entire team memory store for that scope was deleted in one request. On `claude_code_user_marketplaces_updated`, which records changes to a user's Claude Code plugin marketplace selections on Anthropic servers, true means all of that user's selections were removed in one request. The submitted code mislabels the second case.

**Comment 2: the arrays always count zero.** For team memory, `keys_written`, `keys_deleted` and `repo` are withdrawn and never populated. The replacements for the arrays are `keys_written_count` (entries created or updated) and `keys_deleted_count` (entries removed).

**Comment 3: keep the state fields.** The record can carry `version`, the store's version number after the change, along with `new_checksum` and `previous_checksum`, taken after and before the change. The earlier checksum is null when the team memory did not exist.

The revision:

```python
def summarize(activity):
    kind = activity.get("type")
    if kind == "claude_code_user_marketplaces_updated":
        if activity["deleted_all"]:
            return "all marketplace selections removed"
        return "marketplace selections updated"
    if kind == "claude_code_team_memory_updated":
        if activity["deleted_all"]:
            return "team memory store deleted"
        return (
            f"version {activity.get('version')}: "
            f"written={activity.get('keys_written_count')} "
            f"removed={activity.get('keys_deleted_count')} "
            f"{activity.get('previous_checksum')} -> {activity.get('new_checksum')}"
        )
    return None
```